Caption format varies between jurisdictions and even between courts in the same state, so a law school clinic's draft needs a visible warning when the local rules are missing. In that case the caption follows the state default and carries the flag `[VERIFY CAPTION: local rules not loaded — confirm format against [Court]'s current rules]`. Where local rules were loaded at cold-start, they govern the caption instead. These are the instructions Claude receives from `/legal-clinic:draft`, the first-draft skill in Anthropic's claude-for-legal repository, which reads the jurisdiction from the clinic's CLAUDE.md.